**Q: Isn't zero data retention a company-wide status? We have it in two places already, a Claude Console organization and one Azure subscription, so a new team calling Claude through Microsoft Foundry should inherit it.**

It won't be inherited from either place. The data retention settings of a Claude Console organization, including any kind of zero data retention (ZDR), have no effect on calls that go through Microsoft Foundry. ZDR on one Azure subscription doesn't extend to a second subscription either. On Foundry, legacy zero data retention (Legacy ZDR) is off unless Anthropic has enabled it for the particular Azure subscription in use. If the new team works in a different subscription, request Legacy ZDR for that one through your Anthropic account team or your Microsoft seller. It is available to eligible customers, subject to Anthropic's approval.